# Decision guide: choosing a query for workspace rate limits

The Claude API's beta List Workspace Rate Limits endpoint, `GET /v1/organizations/workspaces/{workspace_id}/rate_limits`, answers different questions depending on its query parameters. An override, in this guide, is a limiter value stored for the workspace itself rather than inherited from the organization.

| Question | Query |
|---|---|
| What has been customized for this workspace? | no parameters |
| Which values apply, inherited ones included? | `include_inherited=true` |
| What are the overrides for batch groups? | `group_type=batch` |
| Which values apply to web search groups? | `group_type=web_search&include_inherited=true` |

**Reviewing customizations.** Send no parameters. With `include_inherited` left at `false`, only groups and limiter types that have an override are returned.

**Seeing the full picture.** Choose `include_inherited=true` when a group without overrides still matters to you. The endpoint then returns every group with organization-level limits that the workspace can see, listing what it inherits as well as what it overrides.

**Focusing on one area.** The optional `group_type` filter takes one of six values: `batch`, `files`, `model_group`, `skills`, `token_count` and `web_search`. For example:

```bash
curl "https://api.anthropic.com/v1/organizations/workspaces/$WORKSPACE_ID/rate_limits?group_type=skills&include_inherited=true" \
    -H 'anthropic-version: 2026-10-21' \
    -H "Authorization: Bearer $ANTHROPIC_API_KEY"
```

**Combining results from several workspaces.** The endpoint covers one workspace per call, so a report across workspaces needs keys. Every returned entry has `workspace_id`, the ID of the workspace that it applies to, and `rate_limit_id`, the `id` of the organization's RateLimit entry that it applies to. Use the first to tell workspaces apart and the second to link an entry to its organization-level counterpart.